# What a language server adds to Claude Code

A code intelligence plugin links Claude Code to a language server for one language over the Language Server Protocol (LSP). The plugin comes from a marketplace, and the server binary is installed separately on your machine. Once that server is running, Claude has two abilities it otherwise lacks: it gets diagnostics after its edits, and it can navigate code by symbol. Both apply to terminal sessions. Cloud sessions of Claude Code don't start plugin language servers, so neither ability is available there.

**Diagnostics.** Whenever Claude edits or writes a file that the server handles, the server's errors and warnings are delivered to Claude. A type error, a missing import or a syntax error that Claude just introduced becomes visible to it with no compiler run. With `gopls-lsp` installed and `gopls` on the `PATH`, for example, a forgotten import in a Go file reaches Claude before anyone starts a build.

The person at the keyboard sees less by default. The conversation prints a single summary line under the edit:

```
Found N new diagnostic issues in M files (ctrl+o to expand)
```

Pressing **Ctrl+O** opens the individual issues behind that count.

**Navigation.** Claude also has a tool named `LSP`, which asks the running server to look up symbols. It lets Claude find definitions and references by symbol instead of by text search. The `LSP` tool is read-only: it answers lookups and changes no files.